Diego runs customer support for an online retailer. He has been hunting for a way to make his ticket-volume dashboard update itself every night, the way his old reports did, and he can't find a scheduler.

A Claude Data dashboard doesn't refresh on a schedule. Claude refreshes the data when someone opens the dashboard and the data is due for a refresh. The **Refresh data** feature intelligently re-queries for data based on a specified interval and user access patterns. To know how current a number is before quoting it in a meeting, Diego can look at the chart itself, because each chart shows when its data was last refreshed. Claude Data is available on Pro, Max, Ultra, Team, and Enterprise plans.